When you need to change Claude's GitHub access in Slack just once, open the Claude Tag Bundle that grants the access in claude.ai and edit it there. Other needs point to the API: a repository list held under version control, a pipeline that adds or removes a team's repositories, or a repository Claude should read without writing. For these, use Bundle repositories in the Claude Tag API, a beta limited to Claude Enterprise organizations.